**Q: Our Claude API requests already use several other features. If I add `fallbacks` on top, do I have to find the interactions by trial and error?**

No, the interactions are specified. `fallbacks` is the request field for server-side fallback, in which a fallback model takes over a request that Claude refused. How that field works together with other features is covered in the Server-side fallback requests reference, alongside the field's rules and the way each attempt's settings resolve. Go through the features your requests rely on and look up how each combines with `fallbacks`. If fast mode is one of them, there is also a dedicated reference, Fallback with fast mode, on which speed a fallback attempt runs at.